**The verify role error on a bucket that never passed**

"Anthropic could not assume the verify role" can lead several failed **Test setup** checks for Enterprise Frontier Safeguards (EFS, in beta) storage, while the others say a role "must have the setup template's trust policy". If the bucket never passed and has fixed role names such as `anthropic-efs-ingest`, an earlier setup file was used. Anthropic doesn't accept such a new bucket, and changing the roles won't help. Delete the storage destination, then restart **Connect storage** with a new bucket name and the dialog's file or values. With Terraform, use a new folder and don't apply in the earlier one. Remove the earlier roles only if no other bucket uses them.